**Creating, reading, changing and deleting outbound campaigns in Zoom Contact Center**

To create an outbound campaign with the Zoom Contact Center API, send POST to `/contact_center/outbound_campaign/campaigns`, the operation called `createOutboundCampaign`. Seeing which campaigns exist takes a GET on that same path, named `listOutboundCampaigns`. Work on one campaign happens at `/contact_center/outbound_campaign/campaigns/{campaignId}`: fetching it uses GET (`getOutboundCampaign`), changing it uses PATCH (`updateOutboundCampaign`), and deleting it uses DELETE (`deleteOutboundCampaign`). All five belong to the Campaigns tag in the partner-built Zoom plugin's endpoint inventory.